**`ok session=…` and `nack session=…` log lines of the self-hosted runner**

`ok session=…` and `nack session=…` are log lines printed by the orchestrator of the Claude Code self-hosted runner, and version 2.1.318 (November 4, 2026) changed both. The `ok session=…` line moved to stdout at every log level, where it had been debug only and on stderr, and it gained `reason=…` after `jti=…`. The `nack session=…` line began ending its fields with `reason=…`, placed after `retryable=…`. Scripts that match either of these patterns need updating:

```
retryable=true:
retryable=false:
```